**Q: My notes on Claude Code are old. They say tasks can't be removed, `/copy` is only for some people, and I have to paste PR links into Slack myself. Still accurate?**

A: All three notes went out of date with Claude Code 2.1.20, released on January 27, 2026. That version added the ability to delete tasks via the `TaskUpdate` tool. It changed the `/copy` command to be available to all users. It also changed the `/commit-push-pr` skill to automatically post pull request URLs to Slack channels, with one condition: the posting happened when configured via MCP (Model Context Protocol) tools.